**I pasted addresses straight from my browser and proxy rules into `allowed_domains` for a Claude Managed Agents `web_fetch` tool. What needs cleaning up?**

Reduce every entry to a plain hostname. Domain lists for the Managed Agents web tools (beta header `managed-agents-2026-04-01`) do not accept:

- a scheme, as in `https://example.com`
- a port, as in `example.com:443`
- a wildcard, as in `*.example.com`
- a path on a `web_fetch` domain, as in `example.com/*`

Each of those becomes `example.com`, and it should appear only once. The wildcard is unnecessary because a listed domain already matches its subdomains. In Python:

```python
{"name": "web_fetch", "allowed_domains": ["example.com"]}
```

`blocked_domains` follows the same format. Path suffixes are possible only on `web_search` domains. Breaking a format rule returns a 400 `invalid_request_error`.